A conference organizer is assembling a panel on the Model Context Protocol (MCP) and wants speakers who actually set the project's direction. She needs to know who holds those positions.

Two roles fit. Lead Maintainers have final decision authority in MCP, a role also called Benevolent Dictator for Life (BDFL). The current Lead Maintainers are David Soria Parra and Den Delimarsky.

Core Maintainers steer the MCP specification and the overall direction of the project. The current Core Maintainers are:

* Peter Alexander
* Caitie McCaffrey
* Kurtis Van Gent
* Clare Liguori
* Paul Carleton
* Nick Cooper

Lead Maintainers also count as part of the Core Maintainer group. All of them hold these roles as individuals, not as representatives of their employers.